`client.files` is where the Anthropic Python SDK groups its Claude Files API operations: `upload`, `list`, `retrieve_metadata`, `delete` and `download`. The last three act on a single file and take its ID string as the argument.

```python
file_info = client.files.retrieve_metadata("file_011CNha8iCJcU1wXNR6q4V8w")
client.files.delete("file_011CNha8iCJcU1wXNR6q4V8w")
```

`download` carries a limit: it works only for files created by the code execution tool or skills, never for user uploads. The Files API has left beta, so no beta header is sent, and SDK 0.124.0 or later is required. It is not available on Amazon Bedrock or Google Vertex AI.